A platform team runs a build pipeline whose scripts already call the Claude API through the Anthropic SDK, using short-lived tokens obtained from the company's identity provider. Now they want to add Claude Code for automated refactoring and a triage bot built on the Claude Agent SDK, and they have begun drafting separate sign-in logic for each.

That work is unnecessary if their Workload Identity Federation settings are in a profile, a named configuration file holding the parameters for exchanging an identity provider's JWT for an Anthropic token. Claude Code and the Claude Agent SDK choose the active profile in the same order as the Anthropic SDK: `$ANTHROPIC_PROFILE`, then the contents of `<config_dir>/active_config` in the configuration directory, then the name `default`. A federation profile configured there authenticates both tools without additional setup.

```bash
export ANTHROPIC_PROFILE=pipeline
```